While drafting a methods paragraph, a neuroscience lab manager needs to state exactly which cells and peaks were dropped before the chromatin data was modeled. The lab used `analyze_scatac`, the scATAC-seq pipeline function in the PeakVI reference of the scvi-tools skill in Anthropic's bio-research plugin. Its preprocessing is:

```python
sc.pp.calculate_qc_metrics(adata, inplace=True)
adata = adata[adata.obs['n_genes_by_counts'] > 500].copy()
sc.pp.filter_genes(adata, min_cells=10)

adata.X = (adata.X > 0).astype(np.float32)

if adata.n_vars > n_top_peaks:
    peak_accessibility = np.array(adata.X.sum(axis=0)).flatten()
    top_peaks = np.argsort(peak_accessibility)[-n_top_peaks:]
    adata = adata[:, top_peaks].copy()
```

For ATAC data, `n_genes_by_counts` counts peaks per cell, so cells with more than 500 peaks are kept. Peaks seen in fewer than 10 cells are removed. The matrix is binarized because PeakVI works with open-or-closed accessibility. Finally, the `n_top_peaks` most accessible peaks (default 50000) are kept, but only when the matrix has more peaks than that.